"Anthropic-managed tiers" and "Self-managed tiers" are the two views of the Analytics page in Claude for Government. Each view shows usage for one kind of seat tier, and outside the Breakdown tab the page displays one of them at a time. The views differ in content: Self-managed tiers includes spend figures and the credit panel, while Anthropic-managed tiers includes neither.